# Code review: a Claude Managed Agents event loop in TypeScript

The submitted code drives a Claude Managed Agents session with `@anthropic-ai/sdk` (`client.beta.sessions.events`) and answers custom tools, the tools that the client runs itself through its own `callTool` function.

```typescript
await client.beta.sessions.events.send(session.id, {
  events: [{ type: "user.message", content: [{ type: "text", text: "Run the tests" }] }],
});
const stream = await client.beta.sessions.events.stream(session.id);

for await (const event of stream) {
  switch (event.type) {
    case "agent.custom_tool_use":
      if (event.evaluated_permission === "allow") {
        await client.beta.sessions.events.send(session.id, {
          events: [{
            type: "user.custom_tool_result",
            tool_use_id: event.id, // wrong field
            content: [{ type: "text", text: await callTool(event.name, event.input) }],
          }],
        });
      }
      break;
    case "session.status_idle":
      break; // does not leave the loop
  }
}
```

**Order.** The basic streaming loop opens the stream first and sends the `user.message` afterwards. Swap the first two statements. Iterating with `for await` and switching on `event.type` is right.

**Field name.** `tool_use_id` belongs to `user.tool_confirmation`. A `user.custom_tool_result` takes `custom_tool_use_id`. The value, the `id` of the `agent.custom_tool_use` event, is correct.

**Exit.** A bare `break` leaves only the `switch`. Label the loop, `loop: for await (...)`, and guard the exit, since an idle event with `requires_action` means that the session is waiting on this client:

```typescript
case "session.status_idle":
  if (event.stop_reason.type !== "requires_action") {
    break loop;
  }
  break;
```

**Missing branches.** Custom calls marked `ask` get no `user.tool_confirmation`. Paused built-in and MCP calls go unanswered too; add cases for `agent.tool_use` and `agent.mcp_tool_use` that send a confirmation when `evaluated_permission === "ask"`.